**`checkPermission()` and `CanStartRecording(false, 0)` in the Zoom Windows example**

`checkPermission()` is the recording permission test in the Zoom plugin's Windows Meeting SDK screen share capture example (anthropics/knowledge-work-plugins). It calls `CanStartRecording(false, 0)` on the `IMeetingRecordingController`. Any result other than `SDKERR_SUCCESS` makes it call `RequestLocalRecordingPrivilege()` and return false; on success it returns true.

```cpp
bool checkPermission() {
    SDKError err = g_recordController->CanStartRecording(false, 0);
    if (err != SDKERR_SUCCESS) {
        std::cout << "Requesting recording permission..." << std::endl;
        g_recordController->RequestLocalRecordingPrivilege();
        return false;
    }
    return true;
}
```